In client-side direct execution, a do-it-yourself form of programmatic tool calling (Claude calling tools by writing code), you supply Claude with a code execution tool and describe the functions available in that environment. When Claude calls the tool with code, your application runs it locally, where the functions are defined. The benefits are minimal re-architecting and full control over both environment and instructions. The costs concern security: untrusted code runs outside a sandbox, and tool calls can be vectors for code injection.